# How to rotate a tunnel's connector token with curl

These steps use the Claude API's Tunnels API, which is in research preview and may change without a deprecation period.

**1. Set the tunnel ID.** The endpoint has a single path parameter, `tunnel_id`, a string of the form `tnl_...`. Put it in the `TUNNEL_ID` environment variable, and put your key in `ANTHROPIC_API_KEY`.

**2. Send the request.**

```bash
curl https://api.anthropic.com/v1/tunnels/$TUNNEL_ID/rotate_token \
    -H 'Content-Type: application/json' \
    -H 'anthropic-version: 2026-10-21' \
    -H 'anthropic-beta: mcp-tunnels-2026-06-22' \
    -H "Authorization: Bearer $ANTHROPIC_API_KEY" \
    -d '{}'
```

The `anthropic-beta` header must carry `mcp-tunnels-2026-06-22`. The endpoint also accepts two optional headers, `anthropic-version` (sent above as `2026-10-21`) and `anthropic-workspace-id` (omitted above). The body is an empty JSON object, which is valid because the endpoint has no required body parameters.

**3. Read the response.** A successful call returns status 200 and a `BetaTunnelToken` object, the representation of a tunnel's connector token:

```json
{
  "id": "id",
  "tunnel_token": "tunnel_token",
  "type": "tunnel_token"
}
```

The object has three fields: `id`, `tunnel_token` and `type`, where `type` is `"tunnel_token"`. The values above for `id` and `tunnel_token` are placeholders.

**4. Give the fresh value to the connector** before its next restart, because the old token no longer works for new connections.